Gabriel handles billing tooling at a small agency. His folder of invoice instructions for Claude Code has become a jumble: a totals calculator, notes on discount rules, an invoice template and the company logo all sit side by side.

The folder is an Agent Skill, and the agent skills open standard suggests three subdirectories for its supporting files:

- `scripts/` holds executable code, so the totals calculator goes there.
- `references/` holds additional documentation, such as the discount notes.
- `assets/` holds images, templates or other data files, which covers the logo and the invoice template.

SKILL.md, the skill's main file, keeps the essential instructions. Gabriel links from it to the supporting files and states clearly when Claude should load each one, so that Claude reads them only when needed. The layout is a suggestion of the standard rather than a requirement.